**The risk of setting `ANTHROPIC_AUTH_TOKEN` too widely**

`ANTHROPIC_AUTH_TOKEN` gives a cURL request to the Claude API its access token, and it has a side effect: in any place where it is set, it takes precedence over Workload Identity Federation settings. Federation is the setup in which a workload exchanges an identity token for an access token. The mistake to avoid is defining the variable beyond the one shell that runs cURL, for example while testing session creation in Claude Managed Agents (beta). Limit it to that shell.